Priya maintains a small open-source library. She wants a failing pull request worked on in the cloud while she eats lunch, and she needs to know which mode that session will begin in before she walks away from her desk.

Her tool is the `/autofix-pr` command in Claude Code, which starts a cloud session. Claude Code 2.1.359, released January 5, 2027, changed `/autofix-pr` so that this cloud session starts in auto mode. The release made one exception: if auto mode is turned off, the session does not start in it.

To see whether the change applies to her, Priya first checks her installed version:

```
claude --version
```

On 2.1.359, she then types `/autofix-pr` in Claude Code. If auto mode hasn't been turned off for her, the cloud session begins in auto mode without her having to select it.